**The `article_details` example tool**

`article_details` is an example extraction tool for Claude on Amazon Bedrock, described as "Extracts key information from an article". An extraction tool is one whose call arguments carry the structured data. Its input has a `title` string, an `author` string and a `topics` array of strings, and all three fields are required. The Python definition:

```python
article_details_schema = {
    "toolSpec": {
        "name": "article_details",
        "description": "Extracts key information from an article",
        "inputSchema": {
            "json": {
                "type": "object",
                "properties": {
                    "title": {
                        "type": "string",
                        "description": "The title of the article"
                    },
                    "author": {
                        "type": "string",
                        "description": "The author's name"
                    },
                    "topics": {
                        "type": "array",
                        "items": {"type": "string"},
                        "description": "List of key topics mentioned"
                    }
                },
                "required": ["title", "author", "topics"]
            }
        }
    }
}
```